An online marketplace rewrites thousands of seller listings with `claude-sonnet-5-6`. When a request is refused and retried on another model, the owner would sooner see an error than pay full price unnoticed. The same company's checkout chat has the opposite wish: answer the shopper regardless.

Fallback credit, in beta on Claude Platform, lets a retry redeem a token from the refusal so that the conversation isn't cached at cost twice. Its two redemption modes cover both wishes.

| Event | `strict` | `best_effort` |
| --- | --- | --- |
| Token check fails | 400 error, nothing billed | Served at the normal price |
| Redemption unavailable | 529 error | Served at the normal price |

The listing job picks `strict` and handles 400 and 529 errors. The chat picks `best_effort`, accepting a normal-price bill whenever the credit can't apply. It still needs error handling, since some continued responses return a 400 error in either mode.